An astronomy club runs a remote MCP server that lists telescope bookings and equipment status. A volunteer building the club's chat helper has written a relay process that sits between Claude and the server, passing calls one way and results the other. It crashes whenever nobody is watching.

The MCP connector addresses this arrangement. Anthropic launched it in beta on May 22, 2025, as a feature for connecting to remote MCP servers directly from the Messages API. With it, the chat helper's Messages API request could reach the booking server without the volunteer's relay in the middle. Two conditions applied at launch: the connector was a beta feature, and it was described for remote MCP servers. The club's server was already remote, so it matched what the connector was built for.